Claude users may still see their sessions expire after an admin removes the organization's maximum session length. Sessions that were already active keep their scheduled expiration time, and it is new sessions that go back to the default of lasting as long as the user stays active. In Enterprise organizations and Console accounts, an admin makes this change by selecting "Disable" beside Shortened session length.